**The status of Claude Platform's `usage_report` and `cost_report` endpoints**

*An old runbook tells me to pull spend from `cost_report` and tokens from `usage_report`. I planned to port it to an SDK. Any catch?*

There are two catches. The `usage_report` and `cost_report` endpoints are Claude Platform's legacy Usage & Cost Reports, and they are curl-only: they are not available in the SDKs, so there is no SDK method to port to. Check also that your platform offers them. The endpoints and the platforms that offer them are documented at `https://platform.claude.com/docs/en/manage-claude/usage-cost-api.md`.

Since you are reworking the runbook anyway, look at the Usage and Cost Analytics API, which uses a beta header. Its page, `https://platform.claude.com/docs/en/manage-claude/usage-cost-analytics-api.md`, includes a migration table from the legacy reports.